Replacing a faulty preinstalled remote server or Claude Code file, or one of their folders, on a Linux SSH host for Claude Desktop isn't the final step. Verify owners, modes and checksums again, then list the programs still running from `/usr/libexec/claude-desktop-ssh`. Some of them must be ended by root, with a tool such as `kill`, and any work beneath them stops too. The rest stay running. The ones to end are those whose line in the list finishes with `(deleted)`.